**If I forbid questions in an autonomous run, do I lose useful suggestions too?**

*I like it when Claude Fable 5 proposes next steps, but "Shall I…?" halfway through freezes my pipeline.*

You can keep the suggestions and drop the blocking questions, since the difference is timing. A system reminder can explain that nobody is watching live, let reversible actions that follow from the original request go ahead, and allow follow-up offers once the task is done. What it rules out is asking permission before doing work already discussed with the user:

```text
You are operating autonomously. The user is not watching in real time and cannot answer questions mid-task, so asking "Want me to…?" or "Shall I…?" will block the work. For reversible actions that follow from the original request, proceed without asking. Offering follow-ups after the task is done is fine; asking permission after already discussing with the user before doing the work is not.
```